**Which models can run the thinking-across-tool-calls agent?**

*Anthropic's inventory-agent example uses `claude-opus-5-6`. Am I stuck with that one, or are Sonnet and Haiku models listed too?*

Sonnet and Haiku models are listed, along with several other families. The Claude Platform example "Build an agent that thinks across tool calls" names 20 supported models:

- **Fable:** `claude-fable-5-2`, `claude-fable-5-1`, `claude-fable-5`
- **Mythos:** `claude-mythos-5-2`, `claude-mythos-5-1`, `claude-mythos-5`, `claude-mythos-preview`
- **Opus:** `claude-opus-5-6`, `claude-opus-5-5`, `claude-opus-5`, `claude-opus-4-8`, `claude-opus-4-7`, `claude-opus-4-6`, `claude-opus-4-5-20251101`
- **Sonnet:** `claude-sonnet-5-6`, `claude-sonnet-5-5`, `claude-sonnet-5`, `claude-sonnet-4-6`
- **Haiku:** `claude-haiku-5-5`, `claude-haiku-4-5-20251001`

Two of the IDs end in a date, `claude-opus-4-5-20251101` and `claude-haiku-4-5-20251001`. The example's Python code passes `model="claude-opus-5-6"` to `client.messages.create` together with adaptive thinking and one tool.